# Lab: four tree sizes against one saved checkpoint

This exercise uses the Access Transparency transparency log (beta), served through the Compliance API. The sizes are invented for practice.

**Setup.** Monday's run was the first, so it fetched its checkpoint (a signed tree size and Merkle root hash) from the checkpoint endpoint. It saved size 120 with root hash A. That saved checkpoint and the origin string derived from the organization UUID are the two things every later response must verify against.

On Tuesday the verifier does not call the checkpoint endpoint. It requests a consistency proof from size 120, and the response contains the latest checkpoint as well as the proof. Assume that its origin line and signatures pass.

| Tuesday's checkpoint | Append-only result |
| --- | --- |
| Size 118, any root | Fail: the tree shrank |
| Size 120, root A | Pass |
| Size 120, root B | Fail: equal sizes need equal roots |
| Size 135, root C | Pass only if the RFC 9162 consistency proof from (120, A) to (135, C) verifies |

**Extension.** Take the last row as passed. A new event from the Activity Feed has index 130, and its inclusion proof response carries a checkpoint of size 137. May the verifier use it?

Not yet. The size-137 checkpoint needs its own origin check, its own signature check and a consistency proof linking it into the verifier's history. After that, the verifier rebuilds each candidate leaf for the event, hashes it and walks the audit path from index 130 upward. One match with the root hash verifies the event. With no match, the served event differs from the one the log committed.